**Is there a cap on how many tools I can give an agent on Bedrock?**

Yes. When you create a Claude Managed Agents agent on Amazon Bedrock through the beta endpoint `POST /anthropic/v1/agents`, the `tools` array can hold at most 256 entries. Each entry is a tool configuration that the agent can use, such as a toolset or a single custom tool, so the limit counts entries in the array. The field is optional. You can leave it out, and if you send `"tools": null`, Amazon Bedrock treats it the same as an empty array, so the agent is created with no tool configurations.